Logs from a recruiting platform show an occasional `409` with `memory_precondition_failed_error` whenever a background job appends interview-scheduling preferences to the notes its agent keeps in a Claude Managed Agents memory store (public beta; text files that persist across sessions).

The job guards its `memories.update` call with a `content_sha256` precondition, and this error means the hash it sent doesn't match the memory's current content. The fix is to re-read the memory and retry against the fresh state, rebuilding the edit from the new text. In Python:

```python
fresh = client.beta.memory_stores.memories.retrieve(mem.id, memory_store_id=store.id)
client.beta.memory_stores.memories.update(
    fresh.id,
    memory_store_id=store.id,
    content=fresh.content + "\nPrefers morning interviews.",
    precondition={"type": "content_sha256", "content_sha256": fresh.content_sha256},
)
```

A different `409`, `memory_path_conflict_error`, concerns an occupied path. The SDK supplies the `agent-memory-2026-07-22` beta header.